**Prompt caching threshold: 512 tokens**

Prompt caching on Claude Opus 5.6 works for prompts starting at 512 tokens, which is the model's minimum cacheable prompt. Claude Sonnet 5 sets that minimum at 1,024 tokens, twice as high. The threshold also drops for anyone coming from Claude Opus 4.8, 4.7, 4.6, 4.5 or 4.1. Messages API code migrated from any of these models can have shorter prompts cached without being modified.